**Q: What does the main discovery query in tres-rollup-rules group on, and why those fields?**

It groups on the four fields that key a rollup rule. The skill, from the TRES Finance plugin for Claude Code, counts each group and averages its fiat value:

```graphql
query GroupByKey($ts_Gte: DateTime, $ts_Lte: DateTime) {
  subTransaction(
    timestamp_Gte: $ts_Gte, timestamp_Lte: $ts_Lte,
    excludeRollups: true,
    groupBy: ["belongs_to", "asset", "platform", "balance_factor"],
    aggregations: [
      { field: id, function: COUNT, alias: "count" },
      { field: fiatValue, function: AVG, alias: "avgFiat" }
    ]
  ) {
    groupedAggregations { groupKey results { alias value } }
  }
}
```

The returned `groupKey` holds the wallet id, which becomes `internalAccountId`, and the asset key, which becomes `assetId`, along with the platform and balanceFactor (the direction). Those are exactly the four fields a rule needs, so no guessing from names or symbols is involved.